**Five tools for working with STAAD.Pro**

Five tools make up the listed tool set of Bentley's plugin for connecting Claude to STAAD.Pro: `discover_api`, `read_skills`, `list_instances`, `execute_code` and `get_status`. They are exposed by an MCP (Model Context Protocol) server that works through the OpenSTAAD API. In the Claude marketplace, this server from Bentley Systems Inc. is listed under the name OpenSTAAD MCP Server.